The ap-processor skill in Anthropic's small-business plugin tells Claude how to code a deposit or prepayment made to a vendor: it goes to prepaid or vendor deposit. The skill's coding rules include this among the categories that routinely go wrong. The reason they give is that expensing a deposit understates the month and double-counts on delivery.